**Q: First time building a Claude agent through the API. What's the smallest request body that works, and do I have to write a description?**

Two body fields are required by Create Agent (`POST /v1/agents`) in the Claude API's Managed Agents beta: `model`, which identifies the model that powers the agent, and `name`, a human-readable label from 1 to 256 characters long. An empty name falls below the minimum.

A description is not required. The optional `description` field says what the agent does, may be null, and holds up to 2048 characters.

```json
{
  "model": "claude-opus-5-5",
  "name": "Changelog writer",
  "description": "Drafts changelog entries."
}
```

Dropping the `description` field leaves the minimal body. Send the request with `managed-agents-2026-04-01` in the `anthropic-beta` header.